**Forbidding agents defined on the fly**

By default, an agent in Claude Managed Agents (beta) may define unsaved helpers of its own. Closing that off for delegation, for workflows, or for both requires that each closed setting has one or more agents in `predefined_agents`; an empty list brings a 400 error. An update is judged by its resulting configuration, so emptying such a list fails too. The switch is `inline_agents`, in the `multiagent_20261001` type (not offered on Amazon Bedrock):

```json
"subagents": {
  "type": "enabled",
  "inline_agents": { "type": "disabled" },
  "predefined_agents": [{ "type": "self" }]
}
```